**Q: What has to be in the intro of a Claude Cookbook?**

The introduction is required, and the cookbook-audit skill in anthropics/claude-cookbooks, which sets review criteria for these notebooks, specifies three mandatory parts. First comes a problem hook of 1-2 sentences saying what problem is being solved. Next, 1-2 sentences explain why it matters. Then come 2-4 bulleted learning objectives, introduced as "By the end of this cookbook, you'll be able to...". The objectives should use action verbs such as Build, Implement or Deploy, be specific about capabilities, and include context or constraints. One further element is optional: a single sentence on broader applications.